**Deduplicating project documents without downloading them all**

A data loss prevention (DLP) tool that wants to spot duplicate project documents, or compare them against known hashes, can skip fetching every document's text from the Claude API. A hash and a byte size, each derived from the text encoded as UTF-8, are available in a metadata response. They are the `md5` and `size_bytes` fields of the compliance endpoint Get project document metadata, at `GET /v1/compliance/apps/projects/documents/{document_id}/metadata`.